**Where `ANTHROPIC_AUTH_TOKEN` belongs**

`ANTHROPIC_AUTH_TOKEN` supplies the access token of the operator service account, the developer's sending identity, to the cURL samples that call the Claude API in Linked billing (beta). Its scope should be narrow: set it only in the environment that runs those cURL requests. Environments running the SDK or CLI use federation settings instead, and this variable would take priority over them.